**Decision guide: stopping an advisor in Claude Managed Agents**

In Claude Managed Agents (beta), an agent can have an advisor, a model that the primary thread consults mid-turn in a platform-spawned thread. There are three different things "stop the advisor" can mean, and each uses a different mechanism.

**You want to skip this one consultation and let the agent finish.** Find the advisor thread in the session's thread list. It is the one whose `agent` is `{"type": "advisor", "model": ...}`, showing your configured advisor model, and whose `parent_thread_id` is the primary thread. Send a `user.interrupt` that carries that thread's `session_thread_id`. The turn survives: the agent gets a generic notice and continues, exactly as it would if the consultation had failed on its own.

**You want all work in the session to stop.** Send a session-level `user.interrupt`. The primary thread and every other thread halt, and the advisor thread is terminated with its advice undelivered. Choose this only when you intend to stop the agent as well.

**You want the agent to have no advisor in its configuration.** This is an agent update, and the payload depends on the type of its `multiagent` block. For an agent already on `multiagent_20261001`, disable the member explicitly:

```json
{
  "multiagent": {
    "type": "multiagent_20261001",
    "advisor": {"type": "disabled"}
  }
}
```

Omitting `advisor` from the update does not remove it; the existing advisor is kept. For an agent still on the older `coordinator` type, resend its `multiagent` block with that same type and leave the advisor entry out of the `agents` list. If the advisor was the only entry, send `"multiagent": null`.